**Slash commands of the PDF Viewer plugin**

Anthropic's PDF Viewer plugin, from the anthropics/knowledge-work-plugins repository, exposes four slash commands, which are commands typed with a leading slash:

```
/pdf-viewer:open
/pdf-viewer:annotate
/pdf-viewer:fill-form
/pdf-viewer:sign
```

The first of these, `/pdf-viewer:open`, opens a PDF in the plugin's interactive viewer. The remaining three handle marking up a document, completing its form fields and placing a signature or initials image on the page.